`compact_20260112` is the Claude API's native context edit for compaction. A context edit is an entry in the `edits` list of `context_management`, and this one replaces the earlier part of a conversation with a summary so that a long-running agent can continue. It is used with the beta `compact-2026-01-12`. Compaction handles all context growth, including the agent's reasoning text and user back-and-forth as well as tool results. It costs inference because a summarizer model runs, and the summary preserves key decisions and facts but may drop specific numbers or exact phrasing.